The Compliance API distinguishes three ways in which a Claude Code agent proxy destination (a server that rules can send allowed outbound requests to) gets deleted. A direct DeleteAgentProxyDestination call leaves both cause fields unset. Deleting the entire profile, identified by `profile_id`, makes `deleted_with_profile` true. A cascading DeleteAgentProxyCredential, where the deleted credential was the destination's client TLS credential, sets `cascade_trigger_credential_id`. The two cause fields are never set together. Both belong to the `ccr_agent_proxy_destination_deleted` activity returned by GET `/v1/compliance/activities`.